**Rebuilding a Claude Sonnet 5 cost comparison**

An engineer on a recipe-planning app logs how much text goes into and comes out of each Claude API request, counted in tokens, the units that requests are billed in. He wants his spreadsheet to line up with the Claude Sonnet 5 results in Anthropic's cost and intelligence benchmarks, but he lacks the rates.

Those Claude Sonnet 5 figures use $2 USD per million input tokens and $10 USD per million output tokens. Applying the same two rates to his logs puts his input and output costs on the same footing.

Suppose a test run uses 3 million uncached input tokens and 0.5 million output tokens. Input costs 3 × $2 = $6, output costs 0.5 × $10 = $5, and the total is $11 USD. At these rates, one output token costs as much as five input tokens.